**Clearing the leftover organization sign-in in Claude Code**

After an admin edits the managed settings to take out an Enterprise Admin Console organization, each developer's Claude Code in the terminal still holds a leftover sign-in to that organization. Clearing it is the developer's job, and the admin asks for it once the managed settings have been edited. The cleanup has a side effect: any other Claude Code logins that the developer has are removed along with it. The developer types this in the terminal:

```
claude auth logout
```